**I figured a Managed Agents stream would start by telling me the session's current state when I connect. I waited for `session.status_running` and it never came.**

It sends no such snapshot. A Claude Managed Agents (beta) event stream delivers only events that occur after it is opened, and it replays neither current state nor historical events. If you sent your `user.message` before connecting, a fast status transition like `session.status_running` may have fired before the stream opened, and it will never arrive on that stream.

Open `GET /v1/sessions/{id}/events/stream` first, then send events with `POST /v1/sessions/{id}/events`. For the session where you already missed something, list its events with `GET /v1/sessions/{id}/events` and read them from there.